**Fetch first, dispatch second: source code for a sandbox you run**

For an agent to fix a bug in a repository while its tools run on your servers, your orchestrator clones the repository, or fetches the files, ahead of dispatch. It learns what to retrieve from pointers passed through `sessions.create(metadata={...})`. Claude Managed Agents (beta) requires this pattern on self-hosted environments because attaching the content directly fails with a 400: "Environment env_... is a self-hosted environment. `resources` are not supported with self-hosted environments." The two resource types that provoke it are `github_repository` and `file`.